A script at a car-rental firm registered a Google Cloud Storage bucket under the wrong project number. No workspace uses it yet, and the developer wants to clear the registration in code and redo it.

Registration created an External Storage, Anthropic's record of a bucket for customer-owned storage in Enterprise Frontier Safeguards (in beta). The Admin API can delete this record only if no workspace has ever used it, which means its status is `pending_configuration` or `available`. With the Python SDK:

```python
client = anthropic.Anthropic()

deleted = client.beta.organization.external_storage.delete(
    "estrg_01SDCCSbTxrXDpWc1phhtcfK"
)

print(f"id: {deleted.id}")
```

Anthropic deletes the record at once. The delete leaves your bucket and Anthropic's grants in your project. Deleting and registering again is also how you change a `provider_config` field, such as `project_number`, before any workspace uses the bucket.